**Worked example: the order of steps in an Equibles conversation**

Suppose a user has added Equibles, a Claude marketplace plugin for stock research on live market data, and opens a new conversation by asking about one company's financials and its insider ownership. Both topics are within the coverage that the plugin's listing names, alongside prices, options, filings with line citations, earnings calls, 13F ownership, screens and valuations.

**Step 1: load the skill.** The plugin includes a skill, a set of instructions for Claude, named "equibles". Its description reads in part: "Load before the first Equibles MCP tool call in a conversation, because it holds the call budget, citation and card rules every Equibles answer needs." No Equibles tool has been called yet in this conversation, so by that description the skill belongs at this point.

**Step 2: make the tool calls.** An MCP tool call is a request to a tool over the Model Context Protocol. With the skill loaded, its call budget rules are in place before the first request for financials or ownership data goes out.

**Step 3: write the answer.** The skill's citation and card rules are described as needed by every Equibles answer, and that includes this one. The marketplace listing also states that every figure is "dated and sourced". By the listing's claim, then, a number from the company's financials and a number about insider ownership would each come with a date and a source.